**Q: Okay, so the tool search in my MCP host gave the model just a name and a short blurb. How does it learn which arguments to pass?**

It uses the inspect layer, the second of three (catalog, inspect, execute) in a common Model Context Protocol (MCP) progressive discovery design. After identifying a candidate, the model fetches the full definition (input schema, output schema, documentation) for that tool only:

```typescript
get_tool_details({ name: "salesforce_updateRecord" });
```

This example call returns the tool's `name`, `description` and `inputSchema`:

```json
{
  "name": "salesforce_updateRecord",
  "description": "Updates a record in Salesforce",
  "inputSchema": {
    "type": "object",
    "properties": {
      "objectType": {
        "type": "string",
        "description": "Salesforce object type"
      },
      "recordId": { "type": "string", "description": "Record ID to update" },
      "data": { "type": "object", "description": "Fields to update" }
    },
    "required": ["objectType", "recordId", "data"]
  }
}
```

With that schema in context, the model can call the tool knowing its interface.